ClickHouse's MCP server (MCP stands for Model Context Protocol) gives other AI agents a way to query data held in ClickHouse Cloud, the fully managed analytical database. These agents reach the same data that is available to agents built inside ClickHouse Cloud, where users write instructions, add skills and connect tools without code.